The office manager of an animal shelter has added only the five colleagues who asked for Claude. The shelter's new AI use policy says "use our account, not personal ones," yet most staff have no way into that account, so the line means nothing for them.

On a Claude Team or Enterprise plan, the admin rolling out such a policy should invite every staff member there is a seat for, including people who never asked. Counting comes first, because an invitation takes up a seat the moment it is sent, not when it is accepted. The manager opens Organization settings > Organization and access, reads Total seats, and compares that number with the staff list before sending anything. An admin on Enterprise can also ask their Anthropic contact about seats.